# How to Slim Down an Overgrown CLAUDE.md in Claude Code

CLAUDE.md holds guidance that Claude Code always loads. A skill, which is a `SKILL.md` file of instructions, loads its body only when it is used. That difference makes skills the cheaper home for long material, and these steps help you move it there.

**1. Find the procedures.** Read CLAUDE.md and mark each section that has grown into a procedure rather than a fact. Also note any checklist, set of instructions or multi-step routine that you keep pasting into chat. Each one is a candidate for a skill, where even long reference text costs almost nothing until it is needed.

**2. Run the setup checkup.** At the Claude Code prompt, type:

```
/doctor
```

The checkup diagnoses issues and can fix them. Claude reports its findings first and asks for confirmation before it changes anything. For `CLAUDE.md` files, it looks for local files that duplicate checked-in ones and for checked-in content that Claude could derive from the codebase. For the always-loaded guidance that remains, Claude offers to migrate it into skills and nested `CLAUDE.md` files that load on demand.

**3. Audit the instructions themselves.** On Claude Code v2.1.283 or later, type:

```
/doctor prompt-audit
```

This subcommand runs in place of the setup checkup. Claude goes through your `CLAUDE.md` files, skills and other configuration and looks for instructions that are outdated or that conflict.

**Which doctor to use.** The terminal command `claude doctor` is a separate tool. It gives read-only installation diagnostics without starting a session, so use `/doctor` inside a session for this cleanup.